**Building a Cowork design in a codebase**

A person who has a design in Cowork and wants it built in their codebase can start from the menu found under the design's name. One entry there either launches Claude Code with a prompt for building the design or supplies the prompt for pasting. The entry is called Hand off to Claude Code, and it arrived on 2026-10-20 with Claude Desktop v3.1623.0.